An application that reuses a long prompt prefix with Claude Sonnet 5 pays more to store it and much less to read it back. Storing a million tokens costs $4 for the 1-hour option or $2.50 for the 5-minute option, against $2 for ordinary input. Reading a million stored tokens costs $0.20, one tenth of this model's base input rate, a share that varies across Claude models. These three figures are the prompt caching prices for Claude Sonnet 5.